What a buyer could see when choosing a supplier, and who had not yet bid, are both preserved by Anthropic's claude-for-manufacturing plugin. Each bid displayed at the moment of decision goes into `compared_bid_refs`. Suppliers that had no bid in at that moment go into `not_responded`, which stays present as an empty list if all of them answered. The plugin's supplier-bid contract requires both lists on the selection record, the entry written when the buyer states a decision.